**A new `unit` field has to go into our weather tool's schema twenty turns into a chat. Must we restart the conversation?**

Not on the Claude API, Claude Platform on AWS, Claude Models on Google Cloud (Anthropic managed) or Microsoft Foundry. Send beta header `inline-tools-2026-09-15` and append a system message holding a `tool_addition` with the complete new definition. It replaces the earlier `get_weather` from that point on, and `tools[]` stays as first sent. In Python:

```python
{"role": "system", "content": [
    {"type": "tool_addition", "tool": {"type": "tool_definition", "definition": {
        "name": "get_weather",
        "description": "Get weather in the requested unit",
        "input_schema": {"type": "object", "properties": {
            "city": {"type": "string"},
            "unit": {"type": "string", "enum": ["celsius", "fahrenheit"]}}},
    }}},
]}
```

The computer use and browser use tools are exceptions during the beta: declare them in `tools` and add them by reference. Mid-conversation tool changes work on models such as Claude Opus 5.6 and Claude Sonnet 5.6, but not on Claude Sonnet 5.